Whether a government's demand for user information is legally valid is a question that Anthropic checks for itself, one request at a time. Someone who uses Anthropic's services and wonders what happens when an agency asks for their data can expect that request to be assessed for validity. This per-request evaluation is one of the commitments in Anthropic's policy for handling governmental requests for user information.